Resources, in the Model Context Protocol (MCP), are data that Claude can access. Files, documents, and records are examples. They are one of three forms in which an MCP server exposes its capabilities to Claude. The other two are tools, which are actions such as search, create, and modify, and prompts, which are predefined interactions for specific tasks.